**Q: I was halfway through typing my next message in Claude Code and couldn't answer a permission request. Am I correct that it holds off until I deal with my draft?**

Yes, that is the intended behavior as of Claude Code 2.1.339. The release changed permission prompts, and Claude's questions as well, to wait while you have an unsent message. You have three ways to get to the prompt or question and answer it: send the message, clear it, or stash it with Ctrl+S. Until you do one of those, the prompt or question keeps waiting.